A developer builds an automation tool on the Agent SDK and trims which settings it loads, leaving out the project's settings file to keep runs predictable. Afterward, sandboxed commands can read a directory that the project file was supposed to hide.

Excluding a source removes its sandbox restrictions as well. In Claude Code, a settings source can be excluded with the `--setting-sources` flag or with the Agent SDK's `settingSources` option. Once excluded, that source's `sandbox.filesystem` entries, its `Edit` permission rules, and its `Read` deny rules don't apply to the sandbox. The latter two matter because Claude Code otherwise adds `Edit` rules to `allowWrite` and `denyWrite`, and `Read` deny rules to `denyRead`. To restore the block, he either stops excluding the project source or places the `denyRead` entry in a source that the session does load.